**MCP Inspector TUI**

The MCP Inspector TUI is the terminal interface of the Inspector, a tool for exploring Model Context Protocol (MCP) servers. It offers the same interactive exploration of tools, resources, and prompts that the Inspector's web client does. It suits three situations: working on a remote host over SSH, working in a locked-down environment, or simply preferring to stay in the terminal.